`field` is the property of a `billing_detail_updated` activity that names the billing detail that was changed. The activity comes from the Claude API's compliance activity feed, GET `/v1/compliance/activities`. The property takes one of eight values: `billing_address`, `currency`, `invoice_emails`, `legal_name`, `payment_terms`, `purchase_order`, `tax_ids` or `unspecified`. It identifies the detail only, because the activity never includes the changed value.